**`--client-metadata-url` in the MCP Inspector**

`--client-metadata-url` gives the MCP Inspector the URL of a client metadata document that you host, which identifies it as an OAuth client when testing a protected Model Context Protocol (MCP) server. The document's `redirect_uris` must include the Inspector's redirect URI, `http://127.0.0.1:6276/oauth/callback` by default, and the authorization server must be able to fetch the document. A pre-registered client doesn't use this flag. In that case, register the redirect URI and pass `--client-id` instead, plus `--client-secret` if the client has a secret.